**Code review: an early-stop handler for a Claude agent (Python)**

The agent calls the Claude API with Claude Opus 5.6 and shows progress updates (beta), the short notes that arrive as `thinking` blocks before tool calls. This handler works on response content as plain dictionaries:

```python
INTERRUPTED = "This part of the response was interrupted before it finished."

def prepare_resume(content):
    last = content[-1]
    if last["type"] == "thinking" and last["thinking"] == INTERRUPTED:
        content = content[:-1]
    return {"role": "assistant", "content": content}
```

**The constant is right, but the match is narrow.** A response that stops on `max_tokens`, `stop_sequence` or `model_context_window_exceeded` shortly after a tool call or result may end in an update standing in for unfinished work. That block's text equals `INTERRUPTED` under `display: "updates"` and `"summarized"`. Under `"titles"` it gains a trailing newline, and under `"omitted"` it is empty, so the comparison misses both. With Resumable Messages on, no such block exists to match.

**Removing the block is the bug.** Continuing requires the assistant message unchanged:

```python
def prepare_resume(content):
    return {"role": "assistant", "content": content}
```

The caller must then add a `user` message with a `tool_result` answering each `tool_use` block in `content`.

**Check the `display` value before rendering.** If the interface treats any `thinking` text as an update, `"summarized"` will mislead it, because updates and reasoning can't be told apart there. With `"titles"`, an update carries no more than one thinking title. The assumption holds for `"updates"` sent with the `thinking-display-updates-2026-08-18` beta.